A business building on Claude begins in a different place depending on what it provides to its own customers (end customers). If the goal is zero data retention (ZDR), the first step is to check which end customers are eligible. If the goal is to extend Enterprise Frontier Safeguards (EFS) to end customers, the rules to follow are the requirements for promptable and non-promptable offerings.